**`stop_details` on Managed Agents session idle events (PHP SDK)**

`stop_details` was added to Managed Agents session idle events in version 0.53.0 of the Anthropic PHP SDK, released on 2026-09-30. It arrived together with a refusal stop reason on those same events, so the SDK can represent a session that went idle because of a refusal. Version 0.53.0 also added repository error types to Managed Agents session errors.